Mei administers developer tools at a university research lab. Her Claude apps gateway lists Amazon Bedrock first and a `provider: anthropic` entry second. After attaching the lab's Bedrock word filters, she tells colleagues that all traffic is now screened, and one of them asks whether that includes requests served by the second entry.

It doesn't. A `guardrail` block in `gateway.yaml` applies an Amazon Bedrock guardrail to Bedrock upstreams only. When the gateway sends a request to another provider in `upstreams`, that request goes without the guardrail. One provider is handled differently: if the other provider is `mantle`, the gateway refuses to start.

Mei therefore has to describe the coverage accurately: requests through her `bedrock` upstream get the guardrail, and requests through the `anthropic` upstream don't. The `guardrail` block requires Claude Code v2.1.281 or later on the gateway server.